Getting a project online without configuring servers, Docker or a cloud dashboard is what one Claude marketplace listing promises. In the workflow it describes, a person explains to Claude what to build or hands over their code, and Claude takes care of deploying it and publishing it at a live web link. That claim comes from the listing for the Ample Computer plugin.